Before pilot users get access, an administrator wants proof that a real task has been carried from start to finish by one person, and that telemetry is arriving in live OTEL (OpenTelemetry) dashboards. Pilot users also need a working support channel with written escalation paths. Where the organization uses a plugin marketplace, it should already hold, at minimum, the Anthropic plugins that suit the pilot teams. These four confirmations make up the Claude Cowork pre-launch checklist.